**Decision Guide: Matching a Goal to the PostHog Connector for Claude**

The PostHog connector appears on the Claude marketplace at claude.com, where an "Add to Claude" option is provided. It lets users work with their PostHog product data in natural conversation with Claude. This guide pairs common goals with the capabilities and tool names that the listing gives.

**You need to understand the data model.** The listing says the connector lets you browse event and property definitions for this purpose.

**You need to find something or read up on it.** Searching across all PostHog entities and looking up PostHog docs for context are both described in the listing.

**You want to query analytics.** Two query tools are listed. Judging by the names, `query-generate-hogql-from-question` fits a question that needs turning into HogQL, and `query-run` fits a query that is ready to run.

**You want to inspect feature flags.** The two flag tools named with "get" are `feature-flag-get-all` and `feature-flag-get-definition`.

**You want to change feature flags.** The remaining three of the five flag tools are `create-feature-flag`, `update-feature-flag` and `delete-feature-flag`.

**You want to set up an experiment.** The listed tool with a matching name is `experiment-create`.

**You want to check on experiments.** Three of the four experiment tools are named for retrieval: `experiment-get`, `experiment-get-all` and `experiment-results-get`, the last of which refers to results.